`Connection refused — a firewall or proxy may be blocking it (ConnectionRefused)` tells a Claude Code user that nothing answered at the LLM gateway's base URL. A hostname that doesn't resolve produces `Can't reach the API server — check your internet or DNS (ENOTFOUND)` instead. The code in parentheses varies, and either message often follows a silent pause while Claude Code retries with backoff. The address is wrong, or a VPN or firewall blocks the path. A curl test against the gateway fails immediately with the same cause, and the gateway team can confirm the URL and network path.